**Q: Our comparison chart is from a while back and shows us ahead in every row. I suspect the competitive-brief skill would object to both of those things. Am I right?**

You are right on both counts. The competitive-brief skill in Anthropic's product-management plugin says to update feature comparisons regularly because they "get stale fast." An older chart may no longer describe what competing products do.

On the clean sweep, the skill says to be honest about where competitors are ahead, and it gives the reason directly: "A comparison that always shows you winning is not credible." Following its advice here means refreshing the ratings and recording a competitor's lead wherever one exists.